# Design Note: Linking or Embedding Resources in MCP Prompts

A Model Context Protocol (MCP) server that offers an "explain this project" prompt has to get a source file and some reference text to the client. Specification version 2026-07-28 gives prompt messages two ways to do that.

## Option 1: resource link

A message MAY point to a resource without including what is in it. The client receives a URI and can fetch it:

```json
{
  "type": "resource_link",
  "uri": "file:///project/src/main.rs",
  "name": "main.rs",
  "description": "Primary application entry point",
  "mimeType": "text/x-rust"
}
```

A link accepts the same Resource annotations that regular MCP resources accept, and these help a client understand how to use it.

## Option 2: embedded resource

Here the server-managed content, such as documentation, a code sample or other reference material, enters the conversation as part of the message:

```json
{
  "type": "resource",
  "resource": {
    "uri": "resource://example",
    "mimeType": "text/plain",
    "text": "Resource content"
  }
}
```

The payload can be text or binary (blob) data. In both cases the resource MUST have a valid resource URI and the appropriate MIME type, together with either text content or blob data encoded as base64.

## Decision

The reference text is embedded, because the prompt is meant to present it directly in the conversation. The file `main.rs` is additional context, so it is linked and left for the client to fetch. Annotations do not favor either option: every content type in a prompt message supports optional annotations for metadata about audience, priority and modification times.